**Q: As I understand it, someone with only read access to my repo can't set Claude off by mentioning it. Is that right?**

A: That's right. In the Claude Code GitHub Action (anthropics/claude-code-action), only users with write permissions to the repository can trigger Claude. The action's FAQ describes this as a security feature meant to prevent unauthorized use.

The same rule explains the message in which Claude tells someone they don't have permission to trigger it. If a teammate sees that, check their role on the repository: the person writing the comment needs at least write access.